Dimitra Wongsakul maintains a small open-source library and wants every pull request checked for security holes before she merges it. Searching GitHub, she finds the repository `anthropics/claude-code-security-review`, which holds the Claude Code Security Reviewer. It is an AI-powered GitHub Action, meaning an automated step in a repository's workflow, that uses Anthropic's Claude Code tool to examine the code changes in a pull request for vulnerabilities. Its README describes the analysis as deep, semantic and aware of context.

Before setting it up, she reads the note at the very top of that README: "We recommend using the [Claude Security plugin's GitHub Action] instead of this action." The repository still documents how the reviewer works, but the recommendation sends her to the Claude Security plugin's action for her project.